**Q: Which tools come with the Brand24 app for Claude? Exact names, please.**

The Brand24 app for Claude provides four tools, and each name begins with the prefix `brand24_`:

- `brand24_account_events`
- `brand24_project_stats`
- `brand24_project_sources`
- `brand24_topics_overview`

These four names make up the tool list on the app's Claude marketplace listing. Brand24 is listed there as an app for analyzing online discussions, and it lets you ask Claude about your brand, competitors or campaigns and receive answers based on your Brand24 data.